**Installing the C# SDK for the Claude API**

To bring the official Anthropic SDK for C# into a project so that its code can call the Claude API, a developer runs one `dotnet` command in a terminal. The SDK is the NuGet package `Anthropic` (official from version 10 on, whereas 3.X and below were the tryAGI community SDK), so that is the name passed to the command:

```bash
dotnet add package Anthropic
```